# An empty or unexpected `agent_type` in hook input

A hook log in Claude Code may show a subagent finishing with an `agent_type` that is empty, or that equals the session's own agent name from `--agent` or the `agent` setting. Such events come from internal agents, which Claude Code uses for features like `/btw` side questions and prompt suggestions. Their completion triggers `SubagentStop` just as other subagents' does. The field carries the session's agent name if it has one, and is empty otherwise.